A craft brewer looks at her stock of caps and labels only when something is already gone, which is too late. She has just finished a reorder with Claude that she found useful. Step 4 of the `restock` skill in Anthropic's Small Business plugin covers this moment. When Google Calendar is connected, and after a restock the owner found useful, it tells Claude to offer to put a recurring block on the calendar for the reorder decision. The reason given is that reordering "works far better as a rhythm than as a fire drill." The offer is made once. If she says yes, the reorder decision gets a regular slot; if she says no or doesn't answer, the skill tells Claude to drop it.